Each month a cost-saving job at a drone-photography marketplace sweeps the test AWS account and removes access roles and encryption keys that look idle. A developer about to store Claude's safety data there figures she is safe because the job leaves buckets alone.

Sparing the bucket isn't enough. Customer-owned storage, part of the Enterprise Frontier Safeguards (EFS) beta, keeps a workspace's Sealed Safety Data in an Amazon S3 bucket in your own cloud account, and it depends on three things: the bucket, its encryption key, and the roles that give Anthropic access. If something deletes one of them, the bucket stops working. Having no automation that deletes any of the three is a prerequisite. Because some test accounts have cleanup jobs like this one, she should check with the team that manages the cloud account before she begins setup.